A security analyst at a mid-sized logistics firm spends her mornings switching between her Rapid7 account and an AI assistant, copying details across by hand. She wants the assistant to reach her Rapid7 data directly instead.

The Claude marketplace on claude.com lists a plugin for this purpose: Rapid7 Platform MCP. Its listing describes it as "The MCP for the Rapid7 platform." According to that listing, the plugin allows an AI product to connect to the user's Rapid7 data, and the connection runs through a secure MCP gateway.

To get it, she opens the Rapid7 Platform MCP page in the Claude marketplace, at claude.com/marketplace/plugins/rapid7-platform-mcp, and selects the "Add to Claude" link, which opens in a new tab.